# How to Turn Research On and Off in Claude

These steps apply to Research, the Claude feature that runs a series of searches to answer a question in depth. You need a Pro, Max, Team, or Enterprise plan, and you can work in Claude on the web, Claude Desktop, or Claude Mobile.

**Before you start**

Check that web search is turned on. Research requires it in order to function. If you want Claude to use Gmail, Google Calendar, or Google Docs as part of its research, those services need to be connected.

**Turn Research on**

1. Find the "+" button on the bottom left of the chat interface and click it.
2. Click "Research."
3. Look at the bottom of the chat window. A blue indicator appears there when Research is enabled.

**Ask your question**

Type a question as you normally would. Claude then kicks off the research process, searching the web and your internal context. Internal context means your own material, for example the mail, calendar entries, and documents in the Google services that you have connected.

**Turn Research off**

Click the blue indicator at the bottom of the chat window. The indicator has two jobs: it shows that Research is active, and it is the control that disables the feature.